**An expired attestation may not say that it expired**

Searching Claude Compliance API Security posture results for expired attestations by one state value can undercount them. The value for a reached end date ranks last of three, and the response reports only the highest-ranked reason that applies. If the check now fails on a value different from the accepted one, or the accepted risk was already recorded as ended, `setting_changed` is given. If the check passes and leaves no risk to accept, `check_passing` comes ahead of both. Only when neither applies does `review_due` appear.